Two internal tools at a hotel booking company run Claude Opus 5 through the Claude Agent SDK. One uses the stock system prompt preset, and the other replaced it with a hand-written prompt about the company's code style. The second tool keeps spinning up helper agents for trivial work.

The system prompt is where to look. On Claude Opus 5, Claude Code adds a delegation instruction of its own only when the `claude_code` system prompt preset is in use. With a custom system prompt, or with none at all, that instruction is absent and the developer has to supply one. It can tell the model to use subagents, the helper agents it delegates to, only for large, genuinely independent and parallelizable tasks, never for work finishable in a handful of tool calls or for double-checking itself, and to keep spawn counts low.